The **Usage** page of the Claude Console is where customers of Claude Platform on AWS view their Claude Code usage. It takes the place of the Claude Code Analytics API for them. That API, which returns daily aggregated Claude Code metrics from `/v1/organizations/usage_report/claude_code`, is available on the Claude API.